A customer support outsourcer has run one enormous claude.ai project for its agents, and it has piled up thousands of sessions. A developer writing a decommissioning script expects the removal to be slow, but instead it is turned down with a conflict.

Size can be the cause. In the Compliance API, which Claude Enterprise organizations call with a Compliance Access Key holding `delete:compliance_user_data`, Delete project can refuse a project in the new projects experience that has more than 5,000 sessions. The refusal is a 409 Conflict, the same response given when a session blocks the delete, and the call deletes nothing.

Exceeding 5,000 sessions makes refusal possible rather than certain. The script should handle 409 in its own branch and flag the project as not deleted. The rules for repeating a call cover timeouts, 5xx responses, and 429, and none of them names 409.